A settings panel with a slider for sampling will break calls once the backing model is Claude Sonnet 5.6, Claude Fable 5/5.1/5.2, or Claude Opus 5.6, 5.5, 5, 4.8 or 4.7. The Claude API gives a 400 when those models receive sampling parameters. Code inherited from Claude Haiku 4.5 meets a similar wall on Claude Haiku 5.5, where non-default sampling values produce the 400. In all of these cases the remedy is deletion: take `temperature`, `top_p` and `top_k` out of the request.